**Where session transcripts are stored on the host in Claude Desktop SSH remote sessions**

Session transcripts from a Claude Desktop SSH remote session are written to the host, as part of Claude Code's own data in the SSH user's home directory. That data lives in the folder `~/.claude/` and the file `~/.claude.json`. Someone reviewing what a session left on the host should look beyond those two paths, because other parts of the home directory can receive writes from Claude Code and from programs it launches, including MCP servers.